**Q: Our script sets `CLAUDE_CODE_OAUTH_TOKEN` and ran fine until we added `--bare`. Did the token expire?**

Look at the flag before suspecting the token. Claude Code's bare mode, which `--bare` turns on, does not read `CLAUDE_CODE_OAUTH_TOKEN`, so the one-year token from `claude setup-token` is ignored there. A script that passes `--bare` has two ways to authenticate: set `ANTHROPIC_API_KEY` to a key from the Claude Console, or use an `apiKeyHelper`, a script whose output supplies the credential. Anthropic profiles and Workload Identity Federation variables won't fill the gap, because bare mode skips those as well.